Who should get the email? An energy company's developer runs a wind-farm maintenance assistant on Claude Models on Google Cloud (Google managed), and a sister team runs a parts-lookup bot on Amazon Bedrock. Both want zero retention on Claude's most capable models, with encrypted safety records kept in their own storage.

Both are asking for Enterprise Frontier Safeguards (EFS), a beta Zero Data Retention offering for eligible organizations, and the contact differs by platform. On Claude Models on Google Cloud (Google managed), access comes through the company's Anthropic account team, so the maintenance assistant's developer writes to them. On Amazon Bedrock, access comes through AWS, so the parts-lookup team goes there.

One condition is worth checking before either message is sent: for an organization that has a Business Associate Agreement (BAA) with Anthropic, EFS is not currently available on either of these platforms.